# Code review: mixed imports in a bundled TypeScript Agent SDK service

The pull request moves a bundled service to the `/core` entry of the TypeScript Agent SDK (available in v0.3.282 or later) but leaves one import on the package root:

```typescript
import { query } from "@anthropic-ai/claude-agent-sdk/core";
import { InMemorySessionStore } from "@anthropic-ai/claude-agent-sdk";
```

**Blocking: two entries in one process.** The root entry and `/core` are built as separate bundles. With both imports above, the process ends up with two copies of the SDK's classes and two copies of its state. Please import from one of them only.

**Why the second line cannot simply gain `/core`.** `InMemorySessionStore` is one of the exports that `/core` excludes, and `getSessionMessages()` is another. As long as the service needs that class, the root is the correct entry:

```typescript
import { query, InMemorySessionStore } from "@anthropic-ai/claude-agent-sdk";
```

**What we give up.** Our bundle already contains `zod` and `@modelcontextprotocol/sdk`. The root entry inlines its own copies of both. The `/core` entry instead imports them from `node_modules`, at the ranges in the SDK's `peerDependencies`, which would spare the bundle a second copy. If the class can be dropped, move every import to `/core`.

**No change needed at the call site.** Both entries export the same `query()`, the primary function for interacting with Claude Code. It accepts `{ prompt, options }`, where `prompt` is `string | AsyncIterable<SDKUserMessage>` and `options` is an optional `Options`, and it returns a `Query`, an async generator that streams messages as they arrive.